Changing one organization-level setting in TRES Finance does not require resending the others, because the write is a patch: whatever is left out of the call keeps its current value. Someone who needs to know which fields can be written, along with their types and descriptions, can get that list from the MCP `introspect` tool. The mutation that does this work in the TRES MCP GraphQL API is `setOrganizationSettings`.

```graphql
mutation { setOrganizationSettings(costBasisStrategy: FIFO) { organizationSettings { costBasisStrategy } } }
```

Its field list comes from `introspect("setOrganizationSettings")`.